**`org_work_across_apps_enabled` and `org_work_across_apps_disabled`**

These two activity types appear in the activity feed of Anthropic's Compliance API, returned by `GET /v1/compliance/activities`. An `org_work_across_apps_enabled` record means the organization's "Let Claude work across apps" setting was turned on. Its counterpart, `org_work_across_apps_disabled`, means the same setting was turned off. Each record may carry `previous_value` and `current_value`, which are optional and hold a boolean or null.

```json
{
  "type": "org_work_across_apps_enabled",
  "previous_value": false,
  "current_value": true
}
```

The example omits the record's other fields, such as `actor`.